**ToolUniverse and Claude: an introduction**

ToolUniverse is an ecosystem for building AI scientists and AI agents for science. These systems work alongside researchers: they generate hypotheses, convert those hypotheses into research plans that can be executed, run scientific tools, and keep their analyses up to date. The aim is an ongoing research process rather than a one-off summary.

Claude connects to this ecosystem through the ToolUniverse MCP integration, where MCP is the open standard through which the tools are served. The integration opens a library of 600+ vetted scientific tools to Claude. Three kinds of work are intended: exploring large hypothesis spaces, weighing competing hypotheses against one another, and iterating through fast-to-slow cycles of analysis.

Underneath the library is a standardized approach to tool use. An AI scientist discovers and executes tools by two routes. Some tools are local Python functions, and others are remote services served through MCP. ToolUniverse covers both discovery (finding the tool) and execution (running it) for each route.

The place to use the integration is the Claude Desktop App. ToolUniverse is offered there as a desktop extension, and it depends on Claude's ability to use local connectors via a desktop extension. A researcher who wants Claude to work with the ToolUniverse library therefore starts by downloading the Claude Desktop App and then installs the extension from inside the app.